Two-pass deployment is how the Long-Horizon Coding Agent demo (anthropics/riv2025-long-horizon-coding-agent-demo) gets around the chicken-and-egg problem between its CDK stack and the AgentCore execution IAM role. `LEARNINGS.md` lists four steps. First, manually delete the orphaned ECR repository that the failed first deploy left. Second, deploy without the role name so the other resources are created:

```bash
make deploy-infra AGENTCORE_ROLE_NAME=""
```

Third, create the AgentCore execution IAM role by hand. Fourth, redeploy so that the generated policies are attached:

```bash
make deploy-infra
```